**We want our shared integration to run under a service account on Claude Platform, but we don't have one yet. Who makes it, and where?**

An organization admin does. The admin creates it on the Service accounts page in the Claude Console, at `platform.claude.com/keys/service-accounts`, and also adds the new service account to the workspace.

Ask for both steps. A service account key is a Developer API key that acts as the service account, and it works in one workspace or in the workspaces where that account's role allows API use. This request often comes up when replacing a legacy workspace key, the type that acts as no one, for a shared or unattended workload.